Marta runs platform operations at a logistics company. One Monday the Claude workspace her team knew as "Staging" was showing up as "Preprod", and asking around in chat got her nowhere.

The Compliance API activity feed, `GET /v1/compliance/activities`, keeps a record of this kind of edit. When a workspace is updated, the feed logs a `platform_workspace_updated` activity. Its `workspace_id` is the tagged ID of the workspace that was updated, and its `actor` shows who acted. An optional `updates` array describes the edits: every entry has a `type`, a `previous_value` (the value immediately before the change) and a `current_value` (the value immediately after). Both values are strings.

```
GET /v1/compliance/activities?activity_types[]=platform_workspace_updated
```

Marta's rename would appear as this entry:

```json
{"type": "name", "previous_value": "Staging", "current_value": "Preprod"}
```

Because `updates` is optional, her script should cope with activities that lack it.